Student Mateus works through a class project with several Claude Code plugins. A plugin message ends with a list of helper names and no explanation of what is wrong with each:

```text
... still unresolved: <names>
```

His instinct is to reinstall every name on the list, but the causes may differ. In Claude Code this message only says that the named dependencies, the plugins another plugin declares it needs, aren't met. To learn why, he runs this in his shell:

```shell
claude plugin list
```

The output shows each error, and each is fixed according to its own message. For example, `Dependency "<dep>" is not installed` calls for `claude plugin install <dep>@<marketplace>`. `Dependency "<dep>" is disabled` calls for enabling it. `Requires "<dep>" <range>, installed <version>` calls for updating it to a version in the range. Uninstalling the plugin that needs the dependency also resolves these three.